**Q: Say one of my colleagues points Claude at a document whose sensitivity label we've blocked in Claude Enterprise. What happens on their end, and what does Claude get?**

That depends on how the document is reached. When Claude tries to open a file or email with a blocked Microsoft Purview sensitivity label through the Microsoft 365 connector, Claude receives a notice instead of the content. In the Claude add-ins for Office apps (Claude for Excel, PowerPoint, Word, and Outlook), the person sees a message that Claude is unavailable for that document or email. Anthropic described this behavior on December 9, 2026, and cautioned that blocking relies on the labels Microsoft reports and doesn't cover all files or surfaces.